A market-research agent needs to download public web pages, so its developer lets the tool-running pods reach the internet from a Google Kubernetes Engine (GKE) cluster. A colleague asks whether code in those pods could also contact the cluster's own API.

In self-hosted Claude Managed Agents, it could. With `egress.mode: publicInternet`, sandboxes reach public addresses, and a cluster's API endpoint usually has one. Listing the address under `egress.clusterCIDRs` blocks it. On GKE, this command prints the address, with the real cluster name in place of `my-cluster`:

```bash
gcloud container clusters describe my-cluster --format 'value(endpoint)'
```

The developer puts the result in `cma-values.yaml`, the sandboxes chart's values file:

```yaml
egress:
  mode: publicInternet
  clusterCIDRs:
    - 203.0.113.10/32   # the cluster's API endpoint
```

The chart already blocks `10.0.0.0/8`, `172.16.0.0/12`, `192.168.0.0/16` and `100.64.0.0/10`. Any pod, service or node range outside those four is listed as well.